Tokenization method choice can impact three properties of a language model: its performance, its vocabulary size, and its ability to handle out-of-vocabulary words. Tokenization is the encoding of text into tokens, the model's smallest individual units. Claude models do not all tokenize alike. Claude 4.7 and later models and Claude Mythos Preview use a newer tokenizer that produces approximately 30 percent more tokens for the same text than earlier models.